Two prompts for `claude-opus-5-6` can be queued in a single asynchronous submission from TypeScript. Each one becomes an object that pairs an identifier, `custom_id`, with its Messages API arguments under `params`. The objects go into `requests`, and the response supplies the batch's `id` and `processing_status`. The method in `@anthropic-ai/sdk` that does this for the Message Batches API is `client.messages.batches.create`.

```typescript
import Anthropic from "@anthropic-ai/sdk";

const client = new Anthropic();

const messageBatch = await client.messages.batches.create({
  requests: [
    {
      custom_id: "tides",
      params: {
        model: "claude-opus-5-6",
        max_tokens: 16000,
        messages: [{ role: "user", content: "Explain ocean tides" }],
      },
    },
    {
      custom_id: "eclipses",
      params: {
        model: "claude-opus-5-6",
        max_tokens: 16000,
        messages: [{ role: "user", content: "Explain solar eclipses" }],
      },
    },
  ],
});

console.log(`Batch ID: ${messageBatch.id}`);
console.log(`Status: ${messageBatch.processing_status}`);
```